# Briefing: revoked tokens in a Zoom integration

**Context.** The partner-built Zoom plugin in Anthropic's knowledge-work-plugins GitHub repository has an OAuth token lifecycle guide that sets out five best practices. Four concern routine operation: caching S2S tokens, refreshing before expiration, always saving the new refresh token, and encrypting tokens at rest. The fifth, handling revocation gracefully, covers the case where Zoom stops honoring a user's tokens.

**Signals.** Two errors are relevant. Error 4741, "Token has been revoked", means the token was explicitly revoked and the user must re-authorize. A 401 Unauthorized response is broader. It says the access token (the credential sent with API requests) is expired or invalid, and the listed action is to refresh when a refresh token is available and to re-authorize otherwise.

**Likely cause.** When every token for a user is revoked unexpectedly, the guide's explanation is that the user re-authorized the app or removed it. Its advice is to detect both 401 and 4741 errors and prompt the user to authorize again.

**Recommended handling.** The guide's example tests for the revocation code, deletes the tokens stored for that user, and sends the user back into the authorization flow:

```javascript
if (error.code === 4741) {
  await deleteUserTokens(userId);
  res.redirect('/auth'); // Re-authorize
}
```

Refreshing is not listed as a remedy for 4741. The guide notes that a call to Zoom's revoke endpoint invalidates the access token and the refresh token immediately, and that API requests made with a revoked token return 401.